# Worked example: translating Claude Desktop MDM keys into JSON

An organization deploys Claude Desktop settings through a plist on some devices and through a local configuration file on others. Plist and registry deployment use MDM key names, while local-file and bootstrap remote configuration use nested JSON with different names. The task is to express five keys from October 2026 in JSON.

| MDM key | Type | Added in | JSON path |
| - | - | - | - |
| `inferenceTokenWarningPercent` | integer | v4.29.0 (2026-10-27) | `appearance.tokenLimitWarningPercent` |
| `installedUpdateEnforcementEnabled` | boolean | v3.6556.1 (2026-10-22) | `autoUpdate.installedUpdateEnforcement.enabled` |
| `installedUpdateEnforcementHours` | integer | v3.6556.1 (2026-10-22) | `autoUpdate.installedUpdateEnforcement.enforcementHours` |
| `quickEntryScreenshotsEnabled` | boolean | v3.6556.1 (2026-10-22) | `workspace.quickEntry.screenshotsEnabled` |
| `quickEntryFileSharingEnabled` | boolean | v3.6556.1 (2026-10-22) | `workspace.quickEntry.fileSharingEnabled` |

The first row is the hardest to guess. The token limit warning has an MDM name that begins with `inference`, yet its JSON member sits under `appearance` and is called `tokenLimitWarningPercent`. The two enforcement keys, which cover restarting to apply installed updates and the window for doing so, share one object. The two Quick Entry keys do the same: one allows screenshots of the screen and other apps, and the other allows sharing files open in other apps.

Combined, with a placeholder for each value's type, the file is:

```json
{
  "appearance": {
    "tokenLimitWarningPercent": "<integer>"
  },
  "autoUpdate": {
    "installedUpdateEnforcement": {
      "enabled": "<boolean>",
      "enforcementHours": "<integer>"
    }
  },
  "workspace": {
    "quickEntry": {
      "screenshotsEnabled": "<boolean>",
      "fileSharingEnabled": "<boolean>"
    }
  }
}
```

Of the five, only the token limit warning needs v4.29.0. The other four shipped five days earlier, in v3.6556.1.